**Worked example: reading `/eval-builder` scores**

Suppose you approved an eval in Claude Code's `/eval-builder` (public beta). The eval ran `/code-review` on each past pull request in your test set with the defaults, three reviews per pull request at `high` effort, and checked whether the known bugs were reported. A shortened summary looks like this:

```text
Recall      3 of 4 findings caught
Noise       4.1 comments per review of a healthy PR, 0.3 of them important
```

**Recall** counts known bugs caught. Every bug is one finding, and a single pull request can hold several, so four findings need not mean four pull requests. A bug is caught when more than half of its pull request's reviews give it a severity of important. With three reviews, that takes at least two:

| Reviews rating the bug important | Result |
|---|---|
| 3 of 3 | Caught |
| 2 of 3 | Caught |
| 1 of 3 | Missed |
| 0 of 3 | Missed |

**Noise** concerns healthy pull requests, those with no known bug. Here `/code-review` left 4.1 comments per review on average, of which 0.3 were important. The average includes nits and pre-existing bugs that a review can hide.

Some of the important comments could be correct. Ask Claude to list the important comments on healthy pull requests, and label the ones that are real bugs. Labeled comments do not count as noise.

Now imagine you change `REVIEW.md` and the noise figure falls. Before treating that as an improvement, ask Claude which comments disappeared, since some may have pointed at real bugs.